The author of an audiobook-script generator opens a pull request so that declined chapters go to a backup model. A reviewer notices that the same code path already has `resumption` turned on.

The pull request adds client-side fallback, beta SDK middleware for the Messages API that retries a refused request on other listed models. In Python it is `BetaRefusalFallbackMiddleware`. The `resumption` setting belongs to Resumable Messages, and the two can't be combined.

Two Resumable Messages setups rule the middleware out: turning on `resumption`, and the automatic resume in the SDK helpers. Swapping one setup for the other doesn't resolve the conflict. The team has to choose for these chapter requests. It can use the middleware with neither resume mechanism, or keep resuming and leave the middleware off. Because the middleware covers every request that its client sends, resumable requests belong on a client without it.